A timeout, a limit or a switch in Anthropic's Rust SDK is passed through a setter on a builder or on the future, and does not appear as a positional argument. Positional arguments are reserved for what a call cannot do without. A value that may later gain a part is not written as a tuple, and the only place for a `bool` is as the single argument of a setter that bears its name. The anthropic-sdk-rust `CLAUDE.md` groups these under the rule "Leave room for the next option."